The plain-English escalation question is part of Pillar 1 (Risk calibration) in the litigation-legal `/cold-start-interview` skill from anthropics/claude-for-legal. Claude is told to ask it directly: "When a matter needs something above your authority — a settlement offer above your band, a demand you can't answer alone, a hold decision that needs the GC — who does that go to? Give me a name, a role, or "I decide myself."" GC here means general counsel.